Chats that left no entry in a user's history, memory, or search, and none in the organization's telemetry, became possible in third-party (3P) deployments of Claude Desktop on 2026-12-29 with v20.10192.0. They were not hidden from the model provider, which still received the content. Copies on the user's computer were removed when Claude quit, or at the next start if it had crashed. Administrators allowed these chats by setting `incognitoChatsEnabled` to `true`; the default was off.